**Zoom client versions behind participant cutout shapes**

Zoom client 5.11.3 brought the `"circle"`, `"square"` and `"verticalRectangle"` participant cutouts, following `"rectangle"` in 5.11.0 and `"person"` in 5.9.3. The earliest entry, client 5.9.0, is the core Layers API itself. SDK version 0.16 applies to all of them. These numbers come from the version history table for the Zoom Apps SDK Layers API in the Zoom plugin's Layers API reference.